**First part of Claude Code 101: which lessons?**

*Claude Academy, Claude Code 101. What's in the opening block?*

Two lessons make up the opening part of Claude Code 101 on Claude Academy. The part is titled "What is Claude Code?", and its first lesson carries that same title, "What is Claude Code?". The second lesson is "How Claude Code works". Because the part and its first lesson share a name, the title shows up twice in the course outline, once as the group heading and once as the lesson. Installation isn't listed in this part: "Installing Claude Code" is the first lesson of the next part, which is called "Your first prompt".